Context editing is a Claude API feature for context management needs that are more specialized than those server-side compaction handles (compaction summarizes earlier conversation automatically). It offers two additional strategies. Tool result clearing removes old tool results in agentic workflows. Thinking block clearing manages the thinking blocks left over from earlier turns of a conversation.